**When server-side compaction fits**

Server-side compaction, a beta feature of the Claude API (beta header `compact-2026-09-04`), suits AI agents that run long tasks. It swaps older messages for a short summary written by Claude. A typical case is an agent writing a research report, which can take hundreds of tool calls. Each tool call and its result are added to the conversation, and the conversation has to fit in Claude's context window, so the agent needs this way of shrinking it along the way.